**For a Zoom virtual agent on Android, where do I decide whether a link stays in my app or goes out to the browser? And what about links that want a new window?**

The Zoom plugin in Anthropic's knowledge-work-plugins repository treats these as two separate jobs under the heading "URL Governance" in its Android virtual-agent example file, `js-bridge-patterns.md`.

For the first question, the plugin says to use `shouldOverrideUrlLoading`, which is where you apply your policy on opening a link in-app versus in the system browser. Links marked `target="_blank"` get a different mechanism: the plugin recommends multi-window callbacks for handling them.